Which Anthropic retention rules apply to a person's data depends on whether the product is consumer or commercial. Someone on Claude Free, Pro or Max, including someone running Claude Code from an account on one of those plans, should read the Anthropic Privacy Center's separate article for consumer products. An organization that uses Claude for Work, the Anthropic API or a similar commercial product falls under Anthropic's commercial data retention policy instead.